"Respond 200 immediately" is the rule that the zoom-rtms skill, in the partner-built Zoom plugin of anthropics/knowledge-work-plugins, sets for Zoom Realtime Media Streams (RTMS) webhook handlers. If the response is delayed, Zoom retries the webhook, and the retries create duplicate connections. The skill's handler sends the status first and only then calls `connectToRTMS`, its function for opening the signaling socket.

```javascript
const RTMS_EVENTS = ['meeting.rtms_started', 'webinar.rtms_started', 'session.rtms_started'];

app.post('/webhook', (req, res) => {
  res.status(200).send();  // CRITICAL: Respond immediately!

  const { event, payload } = req.body;
  if (RTMS_EVENTS.includes(event)) {
    connectToRTMS(payload);
  }
});
```